**We lost one customer's refresh to a 5xx, and the scheduler has 200 more queued. Let it keep going? The others are independent, surely.**

They share a server, so pause them. In Linked billing (Claude Platform OAuth, beta), a lost network connection, a `5xx` or a timeout can mean that `auth.claude.com` has a fault. If one of those made you stop refreshing a customer, carrying on could cost you more customer connections.

1. Pause the refreshes of your other customers.
2. Refresh a single customer as a test.
3. New tokens came back: resume the rest.
4. `invalid_grant` came back: try a different customer.
5. Anything else: keep the rest paused, and handle that failure by the rule for its type.